# Troubleshooting: A Claude Desktop Code Session Shows Up on My Other Devices

A local or SSH session in the Claude Desktop Code tab appears on other devices after Remote Control connects it to your claude.ai account's session list.

**Symptom: typing `/remote-control` didn't disconnect the session.**
In a session that connected automatically at start, the command leaves Remote Control on and shows:

```
Remote Control is already on. This session connected automatically when it started.
```

Click **Turn off** on that line. Turning off the session's own **Remote Control** switch also disconnects it.

**Symptom: the setting reads Off, but new sessions still connect.**
Open **Settings > Code** or **Settings > Claude Code** and find the **Use Remote Control from your phone and other devices** dropdown, or the **Connect new sessions to Remote Control** switch if your app shows that instead. A display of **Off** or **Only start new sessions** isn't a saved choice if you have never changed either control. To keep new sessions from connecting, put this in `~/.claude/settings.json`:

```json
{
  "remoteControlAtStartup": false
}
```

Terminal sessions also stop connecting automatically after this change. Where managed settings set `remoteControlAtStartup` to `true`, set `disableRemoteControl` to `true` in the same `~/.claude/settings.json` file instead. A session that was connected when you saved that key can stay connected until you turn Remote Control off for it.

**Symptom: a session is already listed on your phone and you want it hidden.**
Archive the session in Desktop. Desktop archives its Remote Control copy too, which removes it from the default session list on your other devices.